**One map per sample input**

Two sample inputs for a Claude tool are written in Go as two maps, since every example is its own `map[string]any`. For a tool whose schema has a string property `order_id`, each map pairs that key with a value like `"A-1001"`. The maps are collected in a slice and assigned to `InputExamples`, a plain, non-beta field of `anthropic.ToolParam` in the Anthropic Go SDK.

```go
InputExamples: []map[string]any{
    {"order_id": "A-1001"},
    {"order_id": "A-1002"},
},
```